**Q: I'm new to valuation. Where does Anthropic's DCF skill say people usually go wrong when working out the cost of capital?**

The dcf-model skill in Anthropic's anthropics/financial-services repository, which builds discounted cash flow (DCF) models in Excel, lists five common errors in calculating WACC, the weighted average cost of capital. The first is mixing book values and market values in the capital structure. The second is incorrectly using equity beta instead of asset (unlevered) beta. Third comes applying the wrong tax rate to the cost of debt. Fourth is an incorrect risk-free rate, and the skill says the current 10-year Treasury must be used. The fifth is failing to adjust for whether the company is in a net debt or a net cash position.